**Q: If Claude makes me a deck, I still need PowerPoint to tweak it and present it, right?**

Not with Claude Slides. It creates presentations that you can edit and present inside Claude. When you do want the deck somewhere else, export it to PowerPoint or PDF. Ask for the deck in a unified Claude conversation, the experience in which chat and Claude Cowork share one thread. After that, make edits yourself or tell Claude what to change, and share the deck by link or export it.

The unified experience is offered on Pro, Max, and Ultra plans on web, desktop, and mobile. On Team and Enterprise plans, it requires **Chat and Cowork unified** to be turned on.